**Q: Every `duration` in Zoom's meeting reports is in minutes, yes?**

No, the unit depends on the endpoint. The minutes-calculation guide in the partner-built Zoom plugin (anthropics/knowledge-work-plugins) notes that a participant's `duration` from `/report/meetings/{id}/participants` is in seconds, so its code divides by 60 to get minutes. The meeting's `duration` from `/report/meetings/{id}` is already in minutes, and the guide uses it directly as the host minutes, the billing unit it lists for the Meeting SDK.

The participant conversion:

```javascript
const participantMinutes = participants.data.participants.map(p => {
  const duration = p.duration; // Already in seconds
  return {
    name: p.name,
    email: p.user_email,
    durationMinutes: Math.round(duration / 60 * 100) / 100
  };
});
```

The meeting value, in the returned object:

```javascript
hostMinutes: meeting.data.duration, // Meeting duration in minutes
```